Where a Claude 3D Builds design goes next decides its file format. For work in another computer-aided design (CAD) program, choose STEP. For a 3D print that keeps colors and print settings, choose 3MF. For most 3D programs, where shape alone is enough, choose STL. All three appear after clicking "Share" and then "Export." 3D Builds is a beta feature of the Pro, Max, and Ultra plans.